**Here's my Managed Agents handler: `case "session.status_idle": break loop;`. Runs that need approval die halfway. What's wrong with it?**

That line treats every idle event as the end of the turn, and one kind isn't. When a Claude Managed Agents session emits `session.status_idle` with `stop_reason.type` equal to `requires_action`, it is waiting on your client, for instance for a decision on a paused tool call. Exiting at that point abandons a turn that still has work to do. Check the stop reason first in your TypeScript loop over `client.beta.sessions.events.stream(session.id)`:

```typescript
case "session.status_idle":
  if (event.stop_reason.type !== "requires_action") break loop;
  break;
```

With `requires_action` the loop goes on streaming, and any other stop reason ends it.